# Decision Guide: Seed Documents in Step 0 of `research-start`

Before it builds any roadmap, the `research-start` skill of the legal-clinic plugin (in Anthropic's repository anthropics/claude-for-legal) has Claude read the clinic's seed documents. The supervising attorney uploaded these files at cold-start: the handbook, filing guides, local court rules, intake forms, example case files and prior memos. The skill describes them as pre-vetted and jurisdiction-specific, and claims that they will beat any Westlaw query in the first 20 minutes of a student's research.

Claude looks at the `## Seed documents` section of `~/.claude/plugins/config/claude-for-legal/legal-clinic/CLAUDE.md` and acts on what it finds.

**If an item's purpose or filename matches the research area:** Claude puts it in a block titled "Seed documents to read first" at the top of the roadmap. Each entry names the file, explains why it matters for this question, and says what it likely covers versus where outside research is still needed. A prior memo on the same issue, or a redacted sample case file in the same practice area, would count as a match.

**If nothing matches:** Claude says so directly, with "No clinic seed documents match this issue — proceeding straight to primary sources". Inventing a match is forbidden.

**If the `LIMITED DATA` flag is set in that section:** Claude adds one line: "Clinic has fewer than 10 seed docs; your professor's precedent bank is thin — lean harder on primary sources and flag what's missing for your supervisor."

**In every case:** the rest of the roadmap is still produced. Seed documents are the first lead and do not replace the statutes, case law areas, secondary sources and search terms that follow them.